A program lead named Oksana pastes survey responses into Claude to find themes, likes the result and clicks thumbs-up. Later she asks Malik, an Owner of their nonprofit's Claude Team account, whether her work helps train Claude.

Malik's answer has two parts. By default, Anthropic does not use conversations (inputs and outputs), files or connected data from Team or Enterprise accounts to train its models. The exception is feedback. When a staff member clicks thumbs-up or thumbs-down on a response, that conversation is submitted to Anthropic and may be used to improve Claude, so Oksana's click falls under the exception. The organization controls this: Owners can turn user feedback on or off. Malik should check how the setting currently stands, choose deliberately, and tell staff what the two buttons do.